**Q: I thought `server_tool_use` blocks were only for web search. What other names should my code expect?**

Web search is one of seven. In a Claude Messages API response, the `name` of a `server_tool_use` content block is one of these values:

- `web_search`
- `web_fetch`
- `code_execution`
- `bash_code_execution`
- `text_editor_code_execution`
- `tool_search_tool_regex`
- `tool_search_tool_bm25`

Whichever server tool it names, the block has `type: "server_tool_use"`, an `id` string, an `input` map and a `caller`. The `caller` is a `DirectCaller`, `ServerToolCaller` or `ServerToolCaller20260120` object. Read `name` to find out which tool was called instead of assuming that every such block is a search.